The class name `MessageCreateParams` does not identify a single type in the Claude API Java SDK. Both `com.anthropic.models.messages` and `com.anthropic.models.beta.messages` define it, and the import has to match the client path that the code calls. The non-beta class goes with `client.messages()`:

```java
import com.anthropic.models.messages.MessageCreateParams;
```

The beta class goes with `client.beta().messages()`:

```java
import com.anthropic.models.beta.messages.MessageCreateParams;
```